A data analyst new to the Anthropic Python SDK prints `response.content` after calling `client.messages.create` and gets a collection of blocks where she expected one readable string. She has been copying the words out of that printout by hand. The content of the response is made of blocks, each with a `type`, and those of type `"text"` carry their words in `block.text`. The Claude Cookbook Deepgram notebook (published April 10, 2024) gathers them with one line:

```python
content = "".join(block.text for block in response.content if block.type == "text")
```

The condition `block.type == "text"` keeps only the text blocks, and `"".join(...)` concatenates their text with nothing in between. The result, `content`, is a single Python string. In the notebook it holds the interview questions generated from an audio transcript, ready to be split and printed.